**Approvals lost to a rebase or a GitHub dismissal in Claude Approvals**

An author rebases, amends, or squashes an approved pull request, force-pushes, and the approved commit is replaced by one with a changed diff. Or GitHub dismisses the approval at a push. If the policy's reuse condition also requires `claude/code_review = pass`, Claude Approvals stops counting that approval. To keep it, narrow the condition so that its sole classifier is `claude/diff`, which rates the size of the change since the approval. Write it as `seats` under `reuse` on the rule in `.claude/approvals.yml`:

```yaml
    reuse:
      seats: "claude/diff <= same_intent"
```